**Why does my Claude Code self-hosted runner exit the moment its sessions finish? Can it stay up for the next one?**

That's the default of `--drain-grace-sec <n>` (`SELF_HOSTED_RUNNER_DRAIN_GRACE_MS`, in milliseconds): `0` exits immediately without polling for more. A positive value keeps the runner alive, re-polling the locked owner's queue for that many seconds first, at the cost of per-session container isolation.

The setting applies until the runner receives a shutdown signal or reaches its retire time. After a first signal deferred with `--defer-shutdown-max-min`, which keeps attached sessions running instead of draining them, the runner exits as soon as it holds no sessions, whatever you set here. Self-hosted environments are a public beta on Team and Enterprise plans.